To give a Claude Agent SDK agent file reading or searching next to its own custom tool, you do not have to write those tools. The Python SDK includes built-ins such as `Read`, `Edit`, `Bash` and `Grep`. List the ones you want by name, beside any MCP tool names, in the `allowed_tools` option. Below, `policy_server` is a server made with `create_sdk_mcp_server` that holds a `check_policy` tool.

```python
options = ClaudeAgentOptions(
    mcp_servers={"expense": policy_server},
    allowed_tools=["Read", "Grep", "mcp__expense__check_policy"],
    setting_sources=[],
    permission_mode="default",
)
```

Whether a call needs user approval depends on `permission_mode`.